**Cutting a 15.8-second wait on a Sonnet 5.5 written reply**

A user waiting on an adjudication memo from Sonnet 5.5 at `high` effort saw nothing for 15.8s under adaptive thinking, and the memo was done at 33.9s with 5 of 5 decisions correct. In the same Claude Cookbook test of November 2, 2026, one change brought first text at 0.5s and completion at 23.2s, but correct decisions fell to 3 of 5. That change was `thinking: {"type": "between_tools"}` on the Claude API. It shortens both time to first token and time to last token, so use it only after your evals confirm accuracy.